An IT administrator at a university with a Claude Enterprise organization has been asked to build a course progress report. Before he writes any code, he wants to see from his terminal what the data on members' Claude Academy courses looks like.

One curl command against the Claude API's List Academy Enrollments endpoint shows it:

```bash
curl https://api.anthropic.com/v1/organizations/academy/enrollments \
    -H 'anthropic-version: 2026-10-21' \
    -H "Authorization: Bearer $ANTHROPIC_API_KEY"
```

The `ANTHROPIC_API_KEY` environment variable has to hold an Admin API key with the `read:academy` scope, since that is the credential this endpoint accepts. A successful call returns JSON in which each enrollment describes one member's progress in one course. The command works for Claude Enterprise organizations only, and not for Claude Platform (Claude Console) organizations or organizations with HIPAA readiness enabled.